# Case study: a configuration task on Claude Fable 5.1, run before and after three prompt changes

A team asks its Claude Fable 5.1 agent, set to `low` effort and equipped with a search tool, to "add support for the new formatter" in a large repository. In the first run the agent configures the formatter from memory, rewrites a long settings file to change a few lines, and repairs an unrelated parsing bug.

**Searching.** Answering from memory is more common at `low` effort on Claude Fable 5.1 than on Claude Fable 5. The team could raise effort for just those turns, but chooses the other remedy, a system prompt nudge. It covers unfamiliar names and names from fields that shift within months, such as AI models and developer tools, and says to:

```text
search before answering, and include the name as the user wrote it in at least one query alongside any reformulations
```

**Editing.** The team appends this to the system prompt, though the first user message would also work. It brings small and medium changes in line with Claude Fable 5's behavior.

```text
The number of tokens used to edit files is best minimized, all else being equal. Therefore, when it will not affect the end result, try to surgically edit a file rather than rewrite the entire thing.
```

**Scope.** Unrequested fixes, extensions and extra test files are a known tendency on open-ended features. Anthropic's explicit instruction on what to leave out cuts them substantially, and task success shows no measurable change. Under it, the parsing bug becomes a follow-up item in the summary, because the formatter works without the fix. "Support" could mean formatting on save or only on command, so the instruction has the agent build the one reading that the wording and nearby code back most directly, and name that assumption in its summary.